**What is this "Link" thing that Claude Duet wants me to connect?**

Link is Stripe's digital wallet. Connecting it to Claude Duet gives Claude Duet a way to pay for purchases on your behalf, limited to the purchases that you approve. If you ask Claude Duet to reorder ink for the office printer, for example, it can find the item, ask you to approve the purchase, and then pay through Link once you have approved the amount in the Link app. Link is available in Claude Duet, a research preview for Pro and Max plans in the US, and you need a US payment method to use it.